**Can my own worker use a vault API key?**

A developer running file and bash tools on their own worker, in a Claude Managed Agents (beta) `self_hosted` environment, may hope to have an API key substituted into outgoing requests from a vault, the platform's credential store. That option is unavailable there. The substitution depends on Anthropic-managed egress, and the vault credential type that performs it, `environment_variable`, is unsupported with self-hosted sandboxes.